Turning a Claude Managed Agents event stream into something a chat UI can display takes two kinds of folding in the road trip planner quickstart. The event log has to become renderable turns, with thread events placed in the rail and the chat, and `src/lib/transcript.ts` handles that work. Streaming previews have to be accumulated in the browser as well, which `src/lib/use-managed-agent-session.ts` does by way of the SDK helper `accumulateManagedAgentsEvent`.